A coworking-space operator's agent reads member emails, runs scripts, and can deactivate memberships. The developer has two fears: an email that talks the agent into mass deactivations, and a script that misuses the billing key.

One control in Claude Managed Agents (beta) is listed against both fears: approvals for risky actions. It has different partners for each.

- When untrusted input steers the agent, approvals work with the smallest tool set and with keeping untrusted input away from powerful tools.
- When code in the sandbox can use a credential, approvals work with credentials in vaults and with limited networking.

The developer adds approvals for deactivations, trims the tools, moves the billing key into a vault, where secrets are kept outside the sandbox, and limits the network. Some risk remains, and the key's own permissions still have to be narrowed at the billing service.